**Am I on the wrong SDK version? I can't find `agent_token_header` or `auth` on the MCP server type when targeting self-hosted Claude Managed Agents.**

The Claude SDKs don't define these two fields, which make the server send an agent identity token. You have two options: attach the field to the MCP server entry as an extra field, or send the request as plain JSON. The Python, TypeScript, Go, Java, PHP and Ruby SDK pages explain extra fields.

Some of those pages demonstrate extra fields only at a request's top level, not inside a list entry. In that case, pass the entire `mcp_servers` list as the extra field, with `auth` or `agent_token_header` inside its entry:

```json
{
  "mcp_servers": [
    {
      "type": "url",
      "name": "tickets",
      "url": "https://mcp-gateway.example.com/tickets",
      "auth": {
        "type": "agent_token",
        "audience": "https://mcp-gateway.example.com"
      }
    }
  ]
}
```